Channel instructions in Claude Tag are additive. A Slack channel's own instructions for Claude are added to those of its workspace, whereas any other workspace setting applies only in channels that don't set their own. Clearing them through the Claude Tag API (beta, Claude Enterprise organizations only) looks like this in Python:

```python
client = anthropic.Anthropic()

channel = client.beta.organization.claude_tag.slack_channels.update(
    "slch_011CZkZmRt4vNq8sHbYw2KdX",
    settings={"instructions": None},
)

print(channel.settings.instructions)
```

Afterward the response carries no instructions, and the inherited ones are the only ones in effect.